The Pitch Agent plugin for Claude includes seven components, according to its marketplace listing. They are `3-statement-model`, `audit-xls`, `comps-analysis`, `dcf-model`, `deck-refresh`, `ib-check-deck` and `pitch-agent`. The first four deal with financial models and spreadsheets, the next two update and review presentations, and the last, which shares its name with the plugin, is the end-to-end investment banking pitch agent.